Reviewing a colleague's pull request for a conference app, a developer notices that many Zoom Events permissions seem to appear twice, once with an extra word on the end. He asks whether the longer name opens more endpoints.

For several families it does not. In the classic OAuth scopes reference of the partner-built Zoom plugin (anthropics/knowledge-work-plugins), the Zoom Events scopes for access links, attendee actions, basic events, co-editors and email each come as a plain scope and an `:admin` variant, and each pair lists the same associated APIs, sometimes in a different order.

One such pair is `zoom_events_basic:read` and `zoom_events_basic:read:admin`. Both list Get an event and List events. Their descriptions differ: the first is "View your Zoom events" and the second is "View all events information". In other pairs, such as the email scopes, even the description is identical.